Every Monday, the owner of a small bike shop reopens her inventory assistant and pastes in last week's notes about suppliers and slow sellers. The developer would like Claude to keep those notes itself.

The Claude API memory tool does this. It lets Claude store and retrieve information across conversations through a memory file directory, `/memories`. Claude can create, read, update and delete files there, and the files persist between sessions, so a note on supplier lead times written this week can be read and revised next week. The tool is client-side, which means the developer's implementation controls where the files are stored.

One kind of content stays out. API keys, passwords, tokens and other secrets must never be stored in memory files, so the password to a supplier's ordering portal does not belong among the notes.